**Q: Our Managed Agents webhook endpoint just went silent and shows as disabled. Nobody on the team touched it. What can cause that, and do we get the missed events back?**

The platform disables an endpoint automatically in three cases:

1. The endpoint answers with a `3xx` redirect.
2. The URL resolves to a non-public IP address at connect time.
3. Deliveries fail continuously for a sustained period.

Each case sets `disabled_reason`, so check that value to learn which one you hit. All three can be reversed from the Console once you've fixed the cause.

Events emitted while the endpoint was disabled are not replayed. To catch up on that gap, list or fetch the affected resources and update your records from their current state.